Effort-only `system` messages have empty content and set nothing but the effort level, so they render nothing at their position in a Claude Messages API conversation (select models). One can come first in `messages` or follow any turn, as long as it goes after everything already sent. The freedom ends when an adjacent `system` message carries content (`text`, `tool_addition` or `tool_removal` blocks). Consecutive `system` messages are judged together, and the stricter content placement rules then apply to the whole group.